A title that states the takeaway, axes labeled with their units and a single idea per image are what the Clinical Trial Forecast skill asks of its simulation charts. The plotting library it specifies is matplotlib. These rules are written in the skill's simulation brief (`prompts/sim_brief.md` in anthropics/life-sciences), the prompt for the agent that builds the trial's Monte Carlo simulation, and they describe the deliverable listed as `figures/*.png`.